If 2% of requests take 30 s, mean latency hardly changes, so slow requests show up only in p99, the maximum, or a count of requests beyond a fixed limit like 5 s. Availability figures have blind spots too: those that count only 5xx responses overlook requests that never arrived, 4xx errors from auth or quota failures, and timeouts that a proxy surfaces as 499/504. Anthropic's claude-tag-oncall plugin lists both problems among the common measurement traps in the checklist for its `incident-investigate` skill.